**Q: The Bedrock setup examples set `ANTHROPIC_MODEL`, so I added it to our self-hosted runner's container spec. Sessions ignore it completely. What did I miss?**

Nothing in your syntax. The Claude Code self-hosted runner (self-hosted environments are in public beta on Team and Enterprise plans) strips both `ANTHROPIC_MODEL` and `ANTHROPIC_DEFAULT_MODEL` from the environment it hands to sessions, even though the provider setup examples use `ANTHROPIC_MODEL`. So neither variable can pick the model on Amazon Bedrock or Google Cloud's Agent Platform.

Anthropic's control plane supplies the model for each session. If a session starts with no model specified, Claude Code falls back to its default for that provider. What you can still influence from the runner's environment is which version an alias like `opus` resolves to, using the per-family pinning variables.